If a user declines, or never answers, the installation of a local server stops there. A Model Context Protocol (MCP) client offering one-click local server configuration may continue only after the user does something affirmative, such as clicking a button or ticking a checkbox, and a way to cancel has to be available. Silence does not count as approval. These MUST-level rules on approval, cancellation and refusal belong to SEP-1024, a finalized proposal originally created on 2025-07-22.